**I keep seeing a "gotchas" file mentioned for Anthropic's CRM skill. What's actually in it?**

The gotchas reference belongs to the `crm-autopilot` skill, one of the skills in Anthropic's small-business plugin, which lives in the anthropics/knowledge-work-plugins repository on GitHub. It collects the edge cases where the skill is most likely to produce bad CRM data. Every entry follows a Good / Bad pattern: it names the problem, explains why it matters, then shows a wrong response next to a right one. The cases cover duplicate contacts, overlong activity bodies, auto-created deals, empty HubSpot portals, deal stage changes inferred from email wording, and overwritten next steps.